**Implementing a method is enough to enable the tool**

No opt-in step separates writing a desktop tool from offering it to Claude: in the computer toolset (beta, Python and TypeScript SDKs), whatever the driver implements is on by default. For a driver with `type`, `key` or `hold_key`, construction therefore fails with a configuration error unless an approval function is supplied or `configs` switches those tools off. The approval function is passed as `confirm`. With `MyDesktop` as your keyboard-capable driver class and `display` as your desktop wrapper:

```python
desktop = MyDesktop(display, confirm=confirm)
```